**Recognizing a newly created Managed Agents session**

An ID with the prefix `sesn_`, such as `sesn_011CZkZAtmR3yMPDzynEDxu7`, identifies a session in Claude Managed Agents (beta). It arrives in a JSON object marked `"type": "session"`. That object describes the setup through `agent`, `environment_id`, `resources`, `vault_ids`, `async_tools`, `budget` and `deployment_id`. It reports state and consumption through `status` (shown as `"idle"` in Anthropic's example), `outcome_evaluations`, `stats` and `usage`, and it also includes `title` and `metadata`. This object is the HTTP 200 result of Create Session, `POST /v1/sessions`.